**I maintain a Python library whose users reach Claude through different clouds. Could someone map each cloud platform to its `anthropic` install command?**

The Anthropic Python SDK adds cloud-platform support through pip extras, the bracketed names after the package:

| Platform | Install command |
|---|---|
| Amazon Bedrock | `pip install "anthropic[bedrock]"` |
| Claude Platform on AWS | `pip install "anthropic[aws]"` |
| Claude Models on Google Cloud (Google managed) | `pip install "anthropic[vertex]"` |
| Claude Models on Google Cloud (Anthropic managed) | `pip install "anthropic[google_cloud]"` |
| Microsoft Foundry | `pip install anthropic` |

Microsoft Foundry is the odd one out: its support is included in the base package, so no extra is required. AWS and Google Cloud each have two offerings with separate extras, so ask users which one they're on.